**I've sat through plenty of vendor pitches. Do Anthropic's own lawyers use Claude, and for what?**

Anthropic says they do. Its blog article "How Anthropic uses Claude for legal work" looks at how the company's own legal team uses Claude in daily practice. Three areas of work are named: PIAs, marketing review, and contract redlining. Anthropic lists the article as a resource in its guide "Claude for the legal industry," where it is described as "a look at how our own legal team uses Claude in daily practice." The account is Anthropic's description of its own in-house legal team's use of Claude.